A freight brokerage lets its dispatchers ask Claude about loads stored in an internal system. The connection ran untouched for months, and the engineer who built it keeps no calendar entries for it. She wonders what could break it with nobody changing a thing.

Her setup is an MCP tunnel in Claude Enterprise, and it depends on three credentials that run out over time. The tunnel stack, meaning the software she deployed for the tunnel, has a connect token, a server certificate and a certificate authority (CA). Once any one of them expires, requests through the tunnel fail.

The fix is a reminder for each credential's expiry date. Where she finds each date depends on the certificate option that her install uses. The connect token's date is always on the tunnel's page in claude.ai, under **Organization settings > Tunnels**.